**Do existing Cowork scheduled tasks need recreating after a Content capture change?**

*Q: We have cloud scheduled tasks from months ago. I assume they're stuck with the old capture settings for OpenTelemetry events?*

They aren't. Saving the Cowork **Content capture** checkboxes also applies to existing scheduled tasks in the cloud, beginning with the next run that starts its own session.

Continued sessions need attention. When a user continues an earlier run's session, the new events can carry content that you selected after that run took place. With **Full model API traffic** selected (the request and response bodies of calls to the model), those new events can also include the session's earlier prompts, responses, tool inputs, and tool results.